# Code review: thinking settings and cost accounting for a Claude API sweep (Python)

A teammate submitted this draft for comparing Claude Opus 5.5, Sonnet 5.5 and Haiku 5.5. The review compares it with the Claude Cookbook's latency optimization notebook.

```python
def thinking_param(kind):
    return {"type": kind, "display": "omitted"}

def dollars(tokens, rates):
    return (tokens["input_tokens"] * rates["input_tokens"]
            + tokens["output_tokens"] * rates["output_tokens"]) / 1e6
```

**Comment 1: `display` is attached to every type.** The notebook adds `"display": "omitted"` only when the thinking type is `"adaptive"`. The other types are sent with `type` alone.

**Comment 2: document which type pairs with which model.** The value becomes the request's `thinking` parameter. The notebook's baseline type is `"adaptive"`. As alternatives it uses `"disabled"`, meaning thinking off, with Haiku 5.5, and `"between_tools"` with Sonnet 5.5.

**Comment 3: two token categories are unpriced.** The notebook's estimate covers input tokens, cache writes, cache reads and output tokens, each multiplied by the model's own per-million-token rate. The products are summed and divided by 1,000,000. This draft drops both cache terms.

**Comment 4: fast mode is ignored.** Runs that used fast mode, a beta available on Opus 5.5 only among these models, need the total doubled under the list prices of October 16, 2026.

The revised version addresses all four comments:

```python
def thinking_param(kind):
    """kind: "adaptive", "disabled" (Haiku 5.5) or "between_tools" (Sonnet 5.5)"""
    thinking = {"type": kind}
    if kind == "adaptive":
        thinking["display"] = "omitted"
    return thinking

def dollars(tokens, rates, speed="standard"):
    usd = sum(tokens[kind] * rate for kind, rate in rates.items()) / 1e6
    return usd * (2.0 if speed == "fast" else 1)
```

Here `rates` holds one model's four prices under the keys `input_tokens`, `cache_write`, `cache_read` and `output_tokens`. The `tokens` dictionary may describe a single call or counts summed over a task.